**Which identity an agent ran as**

A platform administrator at a furniture retailer wants the internal console to show the identity under which each agent thread executes. His draft code wraps the lookup in a check for a missing field and prints "unknown" as a fallback.

That fallback is unnecessary for a thread agent of `type: "agent"` in Managed Agents, a beta of the Claude API. The `execution_identity` field holds the execution principal, meaning the identity that runs execute as, and it is always present. It is snapshotted from the agent at session creation. When runs carry no customer-named principal, the value is the service account form:

```json
"execution_identity": {
  "type": "service_account"
}
```

His console can read `agent.execution_identity` from the session thread object, such as the one returned by Archive Session Thread, and treat `service_account` as the case where no customer-named principal applies.